# Catching submission problems before they bounce

A startup founder, Kwame, is ready to list his product's Claude plugin in Anthropic's directory and would rather not discover missing pieces after submitting.

Two checks come first. From the plugin folder's parent directory, with Claude Code installed, he runs:

```
claude plugin validate ./expense-reports
```

It prints `✔ Validation passed` when the manifest and component files parse, and names the field to fix when they don't.

Next he goes to the developer portal at https://claude.ai/directory/manage and selects **Validate**. The portal runs every validation check. On submission it validates the manifest, README, license and scripts, and the directory requires a license (in the manifest or as a `LICENSE` file) plus a README of at least 40 words, so Kwame confirms those before pressing the button.